`workspace_id`, when sent in a Claude Admin API request that creates a Workload Identity Federation (WIF) rule, enables the rule in that workspace from the moment of creation. A sample value is `wrkspc_01JwQvzr7rXLA5AGx3HKfFUJ`. A create request may leave the field out only if it sets `applies_to_all_workspaces: true`, since one of the two is required. The initial workspace does not fix the set for good: the `/federation_rules/{rule_id}/workspaces` subresource adds further workspaces afterward.